A lower price for repeated tokens and a smaller context are separate outcomes on Claude Platform. One approach to managing tool context delivers the first without the second: later requests pay less for tool definitions that repeat, while the token count in the context window stays where it was. That approach is prompt caching, so an agent that is running out of context gains no room from it.